**Messages to finished agents are skipped**

A helper that has already finished will never look at its inbox again, so queuing text for it is pointless. The Claude Cookbook's Python recipe on multi-agent teams under latency pressure and budgets therefore checks status first and delivers only to agents marked "active" or "waiting". The method that applies this check is `post` on the run's shared `Hub` object, called with a sender, recipients and content. Because it returns just the names it reached, the caller can work out who was missed:

```python
ids = block.input["recipient_ids"]
sent = hub.post(name, ids, block.input["content"])
missed = [r for r in ids if r not in sent]
```